`GET /work-item` on `cma-dispatcher` (anthropics/anthropic-cli) can be called again by the same authenticated sandbox pod, which gets the same CMA work item until the dispatcher closes it. Closing happens when the pod's worker exits or the pod is gone. The item counts as collected only once the response has been written to the connection, and a failed write keeps the item for the retry.